Claude's product surfaces come online in a specific order in most legal pilots, according to Anthropic's legal adoption roadmap. Skills and plugins are first, because they are low-risk and high-reuse. The Microsoft 365 add-ins follow, extending what the pilot team has built into Word, Excel, PowerPoint and Outlook. Claude Cowork tends to come in at the back end of the pilot, when the team is ready to move from single-document work to matter-level work that spans files and apps.